**We launch a new Claude Managed Agents session every night against one GitHub repo. Do I have to build my own caching so startup isn't slow each time?**

Managed Agents already caches repositories. When a repo is mounted through a `github_repository` resource, the session entry that clones it into the container during initialization, it is cached, and future sessions that use the same repository start faster.

For a nightly job, keep listing the repository in the `resources` of each new session, with its `url` and `authorization_token`. Repositories are attached per session, so every run needs its own entry. The later runs are the ones that benefit from the cache.